**The `messages` argument of `ShoppingAgent.stream_turn`**

`messages`, the first argument of `ShoppingAgent.stream_turn` in anthropics/commerce-agents, is the conversation so far, and it ends with the user's message. The turn appends to this list in place. First comes its context (profile, cart, memory facts, page, clock) as a system message, followed by its assistant messages and tool results. Nothing earlier is edited, so the host stores the list as is. A model before 5.5 gets a different loop, which passes the context as a second system block and compacts a long list.

```python
async for event in agent.stream_turn(messages, session, state):
    send(to_sse(event))
```